`allow_package_managers` is an optional boolean at `config.cloud.networking.limited` in the Anthropic Terraform provider's `anthropic_beta_environment` resource. It permits outbound access to public package registries (PyPI, npm, etc.) beyond the domains listed in `allowed_hosts`. The attribute defaults to `false` on creation and must be `true` when `packages` are specified. Removing it from the configuration keeps the current value.

```terraform
networking = {
  limited = {
    allow_package_managers = true
  }
}
```